A training coordinator at a marketing agency charts one line every week, the `anthropic-skills` row from the Claude API endpoint `GET /v1/organizations/analytics/plugins`. Shortly after the agency turned on Chat and Cowork unified (Cowork's features inside claude.ai chat), the line dropped, and he fears that his workshops stopped working.

The drop does not show that. The `anthropic-skills` row collects use of skills that the Claude desktop app adds to some of the Cowork and Claude Code sessions it runs. Skills used in chat or in cloud sessions almost never add to it. When work moves to chat or cloud sessions, as can happen after Chat and Cowork unified is turned on, the row can fall even though skill use has not.

To learn whether people really use skills less, he should query the `/skills` analytics endpoint, which is the one meant for tracking skill use.